The Claude API error `The block is bound to a different conversation` signals a preserved thinking failure. Preserved thinking decides which thinking blocks (earlier reasoning that your code sends back) a supported model can use, and each block is tied to the `system` prompt, the `tools` and all messages ahead of it. Once any of those differs, the block fails the prefix check, the test of that preceding content, and a 400 error can result.